**Q: We have a pile of emails that are half legal advice and half business chatter, and some have an outsider copied whose role nobody is sure of. How is the privilege-log-review skill supposed to handle those?**

It keeps them marked privileged and flags them for you. The privilege-log-review skill, from the litigation-legal plugin in Anthropic's claude-for-legal repository, has a "three-state rule" under which Claude is told never to decide silently that a subjective threshold isn't met. On any uncertain call, Claude leaves the privilege designation on and adds a ⚠️ flag for the attorney. The skill's examples are an unclear dominant purpose, borderline contemplation of litigation, mixed legal/business content and ambiguous third-party presence. Both of your situations appear on that list.